# Questions and Answers: Missing Systems, Unfamiliar States and New Matters in employment-legal

These answers concern the employment-legal plugin in Anthropic's claude-for-legal repository and its setup skill, cold-start-interview.

**Does leave tracking require an HRIS?**
No. An HRIS is an HR system such as Workday or BambooHR, and the answer given about it at setup feeds /leave-tracker and /log-leave. Leaves are pulled in automatically when HRIS access exists. Without access, the tracker relies on a local register file that the user updates manually, and leaves that are currently open are entered with `/employment-legal:log-leave`.

**What happens with a state that has an employee but no history in the company's memos?**
The skill directs Claude not to invent rules for jurisdictions that the user didn't name. Its example is a single employee in Montana, a state no memo ever mentioned, for which the note reads `[Montana: 1 employee, no history — research on first issue]`. Research is deferred until an issue first comes up.

**How does the footprint affect wage/hour questions?**
The footprint is the set of states and countries where the company has employees. `/employment-legal:wage-hour-qa` is jurisdiction-aware, so a multi-state workforce question is routed against the jurisdictions in that footprint.

**Is there help for entering a new country?**
Yes. `/employment-legal:expansion-kickoff` plans the employment-law workstream when a new country is on the roadmap.

**What does opening an internal investigation involve?**
`/employment-legal:investigation-open` does three things: it creates the privileged workspace, starts the log and routes interviews.

**Are the answers final legal conclusions?**
They are not. The plugin's README describes every output as a draft for attorney review.